`incident-investigate`, the investigation skill in the claude-tag-oncall plugin for @Claude in Slack, accepts requests for actions as well as questions. When someone asks for one, for example "@Claude roll it back", the skill restates the action and waits for that person to confirm. Such a request can be made in an incident channel, or in the monitoring channel by replying in the alert's thread.